A logistics team prototyped its shipment-tracking agent in Python and is now porting the support tooling. The backend service is in Go, and on-call engineers want quick shell commands. They need the same narrowed history everywhere: only tool calls and tool results.

In Claude Managed Agents (beta), listing a session's past events takes a filter that returns only specific event types. Its spelling depends on the interface:

| Interface | Filter name |
|---|---|
| Python SDK | `types` |
| curl | `types[]` |
| CLI | `--type` |
| C# SDK | `Types` |
| Go SDK | `Types` |

The prototype's Python call looks like this:

```python
events = client.beta.sessions.events.list(
    session.id,
    types=["agent.tool_use", "agent.tool_result"],
)
```

The Go service therefore sets `Types`. Engineers using curl write `types[]` with the brackets, and those using the CLI pass `--type`, which is singular.